**Questions and answers: how much access does an Agent Proxy request hook have?**

A request hook is the `request` executable that the self-hosted Agent Proxy runs before Anthropic's check.

*Which traffic passes through it?*
Requests to any host apart from `api.anthropic.com`. The port doesn't matter, and IPv4 addresses and plain HTTP are covered too. The proxy decrypts all connections within the hook's reach. Off port 443, a tunnel is handled as plain HTTP unless the client starts it with a TLS handshake.

*Does redaction hide values from the hook?*
No. Redaction applies to the checks that the proxy sends to Anthropic. The hook reads redacted headers, and the session's `Authorization`, with their real values.

*Are any headers withheld?*
Two kinds: `Proxy-Authorization`, and every header named in `SELF_HOSTED_AGENT_PROXY_STRIP_HEADERS`. What remains is `Host` first and then the headers that the session sent, with a repeated header reduced to one line holding the value the proxy forwards.

*Can the hook reach anything beyond the request?*
Yes. It can read the proxy's own files, including its key.

*What follows for whoever installs one?*
Install a hook only if you trust it. It sees every session's `Authorization` and request bodies as well as those files, and it must not log or store any of them.

*Does that access let the hook change a request?*
It doesn't. The hook can pass, block or answer. Its answer has no way to attach credentials, modify the request's headers, or send the request somewhere else.